A scheduled Claude Managed Agents run can be kicked off in one of two ways when it is defined as a file, and only one may be used. Text written in the Markdown body is turned into a `user.message` kickoff. An Outcome kickoff instead requires an empty body and `initial_events` in the frontmatter. That same frontmatter holds the create-body fields, among them `async_tools` and `schedule`. The agent and environment are referenced by path, or by `env_...` ID for an existing environment. `ant apply` reads all of this from `deployments/<name>.md`, which defines a beta deployment.